**Which Research Desk file holds the event-stream proxy**

The chat round-trip in Anthropic's Research Desk workshop (anthropics/cwc-workshops) consists of sending a message and streaming the reply, and the workshop leaves it unfinished as `TODO(workshop-N)` stubs. One piece that participants build is a proxy for the event stream, using SSE, short for server-sent events. That proxy is TODO 2, and the solutions folder provides its completed form in this file:

```
src/app/api/desk/stream/route.ts
```